While reviewing a pull request for a podcast show-notes generator, an engineer notices that a colleague copied upload code from an older internal project. The code attaches the header value `files-api-2025-04-14` to each request, and the engineer asks whether new code still needs it.

It does not. The Claude Files API, which stores files for use in Messages API requests, is out of beta. In the Python SDK, code calls `client.files` and sends no beta header:

```python
import anthropic
from pathlib import Path

client = anthropic.Anthropic()
uploaded = client.files.upload(file=Path("transcript.pdf"))
```

The one prerequisite is the SDK version: this form needs 0.124.0 or later, so the reviewer checks the pinned version of the `anthropic` package first. The older project that still sends the `files-api-2025-04-14` beta header can be moved off it as well.